**PagerDuty Pre-Commit Risk Score on a new repo**

PagerDuty Pre-Commit Risk Score links a repository to a PagerDuty service when its command is run on a new repo:

```
/risk-score
```

The plugin auto-detects the service by matching the repo name, or it lets the user pick from a list. It then caches the mapping between repo and service, which PagerDuty says makes subsequent checks instant.